**The tempting flag that saves passing a file**

A developer at a cosmetics manufacturer habitually updates Helm releases by reusing whatever values were set last time. Today she has trimmed the list of internal services that Claude can reach, and she is about to deploy it the same way.

For a Claude Enterprise MCP tunnel, that habit is risky: with `--reuse-values`, Helm can keep a route that was deleted. The correct method is to make the edits in `values.yaml` and pass the complete file, using the chart version and digest recorded for the install:

```bash
helm upgrade mcp-tunnel \
  oci://us-docker.pkg.dev/anthropic-public-registry/charts/tunnel:<chart-version>@<chart-digest> \
  -n mcp-tunnel \
  -f values.yaml
```

She replaces both placeholders with her recorded values, and an install under a different name uses that name instead of `mcp-tunnel`. If the digest has been lost, the Helm upgrade options cover that case.